The organizer of a staff social channel in Slack wants Claude to stay out of it for good, and an administrator proposes deleting the channel's Claude setup entirely. That plan does not achieve the goal. Remove Slack Channel, a Claude Tag endpoint in Anthropic's beta API (`DELETE /v1/organizations/claude_tag/slack_channels/{id}`), is refused while `enabled` resolves to `true`, so `enabled` is set to `false` on the channel first. The removal then deletes that `enabled: false` together with the channel's other stored settings. With nothing of its own left, the channel inherits its settings again, and the next time Claude is used there it can set the channel up anew under a new identifier. Removal is therefore not a way to keep Claude out.